The Intent-to-Treat (ITT) population, as Anthropic's clinical-trial-protocol skill defines it, consists of all randomized participants. Each is analyzed according to the treatment assigned at randomization, regardless of the treatment actually received. Everyone who undergoes randomization is included, and there are no exclusions. The skill, part of the anthropics/life-sciences repository, makes ITT the primary population for efficacy analyses and describes it as a conservative approach that preserves randomization.